# Checklist: moving a Linked billing app to another default workspace

With Linked billing, a beta feature on the Claude API, requests that use a customer's own access token run in one workspace of your organization, the OAuth app's default workspace. Order matters when you move it, because archiving the earlier workspace revokes the OAuth tokens of its customers.

1. Confirm that the operator service account, the account that bills linked customers, belongs to the new workspace.
2. In the Claude Console, open the app's **Client authentication** tab, click **Change workspace**, select the new workspace, and click **Save**.
3. Wait a few minutes. Until the change reaches `auth.claude.com`, a refresh can hand back tokens that still run in the earlier workspace.
4. Refresh the OAuth tokens of all customers who have a refresh token.
5. Ask customers without a refresh token to approve again with the same scope. That means repeating the original approval with their existing user profile and no unlink.
6. Only now archive the earlier workspace, if you no longer need it.

## If the archive happened early

Stop refreshing that workspace's customers at once. The outcome depends on timing:

| Customer | No new default workspace yet | New default workspace chosen |
| --- | --- | --- |
| Has a refresh token | `invalid_grant` on refresh | A refresh ends the connection |
| Has none | Access token stops working within a few minutes | Remains linked |

To repair the damage, choose a new default workspace. Then link again, per the "Link a customer again" guide, each customer who had a refresh token, and have the others approve again.